**Q: I poll context usage often for a meter in my app. Can `getContextUsage()` skip the extra token-counting requests?**

Yes, through the `detail` option that Claude Agent SDK for TypeScript 0.3.257 added to `Query.getContextUsage()`. Set `detail` to `'summary'` and the method answers from the last response's usage plus local estimates, without making the per-category token-count API calls. The default is `'full'`, so nothing changes unless you ask for the summary explicitly. Keep in mind that `'summary'` rests partly on local estimates. It suits a frequently refreshed meter, while `'full'` is the choice when you want the per-category counts from the API.